`swap_in` is a small Python function that performs the swap for background compaction (beta, Claude API). It takes the history, the compaction response and `sent`, the number of messages that the compaction request held.

```python
def swap_in(history: list[BetaMessageParam], summary: BetaMessage, sent: int) -> None:
    if summary.stop_reason == "compaction":
        history[:sent] = [{"role": "assistant", "content": summary.content}]
```

Only the first `sent` messages are replaced by the returned assistant message, and later turns remain after it. The regular compaction loop differs here: it replaces the whole history with the returned message.